**Why MCP Servers are not told to demand `offline_access`**

Listing `offline_access` in a resource's response would claim that the resource needs a refresh token, when the scope really expresses a client's desire for long-lived access. A rule forcing MCP Servers to return it would therefore misstate what the resource requires and establish an anti-pattern. On those grounds, mandating the scope in resource responses became one of the alternatives turned down in SEP-2207, the Model Context Protocol (MCP) proposal named OIDC-Flavored Refresh Token Guidance, created 2026-02-04.